A developer at a tutoring startup has all the calls for embedding a Zoom meeting written down but is unsure of their order. For Client View in the Zoom Meeting SDK for Web, the full-page interface driven by `ZoomMtg`, the partner-built Zoom plugin in anthropics/knowledge-work-plugins sets out a sequence. It checks browser compatibility, optionally sets the CDN path, preloads the WebAssembly modules, and loads language resources. `ZoomMtg.init()` then runs inside the `ZoomMtg.i18n.onLoad()` callback, and `ZoomMtg.join()` runs inside init's `success` callback, so each step waits for the one before it.

```javascript
console.log('Requirements:', ZoomMtg.checkSystemRequirements());
// optional: ZoomMtg.setZoomJSLib('https://source.zoom.us/{VERSION}/lib', '/av');
ZoomMtg.preLoadWasm();
ZoomMtg.prepareWebSDK();
ZoomMtg.i18n.load('en-US');
ZoomMtg.i18n.onLoad(() => {
  ZoomMtg.init({
    leaveUrl: '/meeting-ended',
    success: () => {
      ZoomMtg.join(joinPayload);
    },
    error: (err) => console.error('Init failed:', err)
  });
});
```

Here `joinPayload` holds the signature, meeting number, user name and `passWord`.